**So here's a weird one: people are in a meeting in my iPhone app, a phone call comes in or they switch to another app, and things break. Is that a known kind of problem with Zoom's Meeting SDK?**

Yes. The Meeting SDK iOS lifecycle guide in the Zoom plugin for Claude (partner-built, in the anthropics/knowledge-work-plugins repository) names app lifecycle interruption as one of its four failure domains. It gives three examples: a phone call, an audio route change and backgrounding, which is the app moving out of the foreground. The guide's core sequence gives these cases their own step, the fifth of six: background/foreground transitions and interruption recovery. It sits after in-meeting event wiring and before leave/end and cleanup.